**Opting in to the beta for a grade-and-revise session**

Defining an outcome for a session and following the grader's evaluations both depend on events that are in beta. In Python, the Claude Cookbook Outcomes guide of May 3, 2026 opted in by supplying a `betas` argument when creating the agent and again when creating the session:

```python
BETAS = ["managed-agents-2026-04-01"]

client.beta.agents.create(..., betas=BETAS)
client.beta.sessions.create(..., betas=BETAS)
```

The identifier `managed-agents-2026-04-01` names the Claude Managed Agents beta, which includes the `user.define_outcome` event and the `span.outcome_evaluation_*` events.